**Is it safe to drop the tool schema from the second request?**

Once my function has run and I'm returning the output, Claude has what it needs. I don't expect another tool call, so why send the definitions again?

Keep the tool schema, the definition of your tool, in the follow-up request to the Claude API. You're right that Claude probably won't need to call tools again at that point, but the schema has a second job. The conversation history you send contains a tool use block and a tool result block, and Claude needs the schema to understand those tool references. The follow-up request should therefore carry the full message history, the tool result block and the tool schema together.